There are two ways to name Claude Haiku 4.5 in a Claude API request, and they promise different things. The dated ID `claude-haiku-4-5-20251001` is pinned to one version of the model. The shorter name targets whichever dated snapshot is most recent for that minor version, and it sits outside the pinned-version guarantee that model IDs have. That shorter name, `claude-haiku-4-5`, is an alias, a form that the Claude 4.5 models have on the Claude API.